A graduate student building a small web front end with an AI coding assistant keeps wondering how the assistant could confirm that the running page works, without her reading every line or trusting an offline test run. She wants a worked example to study.

Verifiable React is one. It is phase 3 of the "How We Claude Code" workshop sample in Anthropic's GitHub repository anthropics/cwc-workshops, in the folder `how-we-claude-code/phase-3-verify`. It is a small todo app made with Vite and React, and it is built around a single idea: every piece of the app should be trivially verifiable by an AI agent at runtime, not just by a human reading code or by a test suite running offline. She should treat it as a reference to learn from, since the workshop sample is not maintained and does not accept contributions.